An interrupted tool call is a call still in progress when a sandbox hits its 1-hour limit in self-hosted Claude Managed Agents on Kubernetes or Docker Compose. In the new sandbox that continues the turn, the call runs again from the start. There is one exception: if your client approved the call, it returns an error instead.